**Q: I wrote a script hook for Claude Code's Write tool that rejects paths containing `..` or starting with `/etc/` or `/sys/`. A colleague says it has gaps. What are they?**

Your colleague has a point, and the plugin-dev hook migration guide critiques a command hook with the same logic. Its `validate-write.sh` tests the path with these two conditions:

```bash
if [[ "$file_path" == *".."* ]]; then
```

```bash
if [[ "$file_path" == "/etc/"* ]] || [[ "$file_path" == "/sys/"* ]]; then
```

The guide names four problems. The path patterns are hard-coded. The script doesn't understand symlinks. It misses edge cases, the example given being `/etc` versus `/etc/`. And it gives no consideration to the content of the file, since it only examines the path. As a replacement, the guide shows a prompt hook, where an LLM reviews both the path and a preview of the content.